`effort` and task budgets answer different needs on the Claude API and are meant to be used together. The effort parameter governs how thoroughly Claude reasons about each individual step. A task budget, available in beta through the header `task-budgets-2026-03-13` on supported models such as claude-opus-5-6, caps the total work Claude does over an entire agentic loop. One setting shapes the depth of each step, and the other bounds the sum of all the steps.